**An effort choice that didn't last**

Rafael, an embedded systems developer, set Claude to its `max` level for a difficult timing bug on Monday. In a new session on Tuesday the level was no longer `max`, although a lower level he once chose had stuck.

This is how the **Effort** control works in the Claude Code VS Code extension. The control selects an effort level, and it appears in the model picker when the selected model supports it. The `max` level lasts only for the current session. Any other level becomes the default for that model.

To open the picker, Rafael clicks the current model's name at the bottom of the prompt box, or types `/model` there. He switches models in the same picker. For another session at the `max` level, he opens it and selects `max` again.